During a tool review, security engineer Hana sketches an attack: a rogue program takes the place of a helper process on its local socket or pipe, waits for a command-line client to connect, and collects whatever credentials arrive. She asks whether the team needs a wrapper script to check the listener first.

For the MCP Inspector's mcpdo tool (v2), that check is built in. mcpdo holds MCP connections in a background daemon, `mcpdod`, and authentication runs both ways. Clients must present a bearer token, and the daemon must prove itself too. Before sending anything, every `mcpdo` command issues a `hello` challenge on each connection, which makes the daemon show that it holds the same token.

A process impersonating the daemon on its Unix socket (macOS and Linux) or named pipe (Windows) consequently receives no credentials.